**Why does my EFS bucket keep old objects that never expire?**

*Some very old objects are piling up. I thought lifecycle rules cleared everything.*

They don't. In a customer-owned Amazon S3 bucket for Enterprise Frontier Safeguards (EFS, in beta), no lifecycle rule in the setup files deletes these leftovers:

- **`slab/`:** Anthropic searches each day's objects for ones to delete, but for a limited number of days only. Anything not deleted by then remains.
- **`slab-manifest/`:** Anthropic's software never deletes here, so objects accumulate.
- **`media/`:** interrupted or repeated writes can leave objects that Anthropic no longer tracks. They remain encrypted. A monthly cleanup looks for them but can leave them in place.

While a workspace uses the bucket, leave these objects alone.